Help desk tickets at a property management firm say that connecting a leasing tool to Claude Desktop fails after people enter their credentials. The technician opens Claude Desktop's `main.log` and finds a rejected referrer host. That hostname differs from the one in the vendor's authorization URL.

Some identity providers complete sign-in from a host other than the one in their authorization URL. A managed MCP server handles this through the **Additional redirect referrer hosts** field, which appears when **OAuth** is set to **Bring your own client** on the **Connectors** page of the Enterprise Admin Console.

The administrator copies the hostname that `main.log` names and enters it in that field. If several hosts are rejected, the field takes all of them, separated by spaces.